**Q: If I flip a setting's `type` in a Managed Agents `multiagent` update, do its old fields carry over? And can I skip `type` on partial updates?**

Neither works that way. In a Claude Managed Agents (beta) update that keeps the `multiagent_20261001` type, a setting such as `workflows`, `subagents` or `advisor` sent with a different `type` replaces the stored setting. The fields you leave out of it take their defaults, so include any values you want.

Every object you send needs its `type`. An enabled `advisor`, the model the agent consults for guidance, also needs its `model`. This update switches a disabled advisor on:

```json
{
  "multiagent": {
    "type": "multiagent_20261001",
    "advisor": { "type": "enabled", "model": "claude-opus-5-6" }
  }
}
```

The `multiagent_20261001` type and advisor models aren't available on Amazon Bedrock.